**We never replaced the proxy cert that the setup component produced for our Claude Enterprise MCP tunnel. Will it be valid for a route we add now?**

Yes. Each route, which maps a name to an internal MCP server, brings a new hostname, and the proxy's server certificate has to cover it. The setup component's certificate is a wildcard certificate, so the new hostname is already covered and there's nothing to renew for the route. The same holds for another wildcard certificate. The answer changes for any other kind: you would need to renew the server certificate with one that covers the new hostname as well as the existing ones.